**Q: A Claude API 400 complains about an invalid `signature` at `messages.7.content.0`. Is that my API key? What do I change?**

The `signature` belongs to a `thinking` block, not to your credentials. Models with preserved thinking, such as Claude Fable 5.2, bind each block to the conversation that produced it. The error reads:

```text
messages.7.content.0: Invalid `signature` in `thinking` block. The block is bound to a different conversation. Remove the block, or set `thinking.block_binding.prefix_mismatch_behavior` to "drop_block".
```

The leading path identifies the failing block. The message then offers two remedies: delete that block from the request, or set `thinking.block_binding.prefix_mismatch_behavior` to `"drop_block"`, so the API drops the block instead of failing. That field requires the beta header `thinking-binding-controls-2026-08-01`.